Both project IDs work with the beta project tag endpoints after a claude.ai upgrade: the ID of the archived classic project and the ID of the upgraded project in the new projects experience. They tag different things. New work runs in the upgraded project, so tagging that work takes the upgraded ID. A tag set through the classic ID after the upgrade remains on the classic project and doesn't reach the upgraded one.